**A feature flag just switched off our custom `render_preview` tool, which we answer asynchronously. What do we do in conversations that already used it?**

Leave its definition in `tools`. On Claude's Messages API, once a call has been answered with `status: "running"` (an async call), dropping the definition causes a 400 error. You have two ways to retire the tool. If mid-conversation tool changes, which are in beta, are available on your model, withdraw it with a `tool_removal` block. On a model without them, answer every further call with a `failed` result that says the tool is gone:

```json
{
  "type": "tool_result",
  "tool_use_id": "toolu_07",
  "content": "render_preview is no longer available.",
  "status": "failed"
}
```

The `content` must be non-empty text, and the block can't also have `is_error`.